**We juggle several API keys. When `/claude-api latency-optimize` works while I'm away, how do I know what gets billed and how much?**

An unattended run states briefly which credential variable and which base URL its Claude API calls use. The amount is whatever you named. In "find what you can, I'm out for two hours, keep it under fifty dollars", the fifty dollars is consent to spend up to that figure and nothing beyond it, and the two hours is a limit too. If you name no budget, nothing billed runs: it does all the unbilled work, such as reading code and logs, and leaves the paid part as one step ready for you to approve. It asks no questions while you're gone and records its assumptions in the report.